A restaurant ordering agent forces a tool call on every turn, runs slow kitchen lookups as async tools, and updates its instructions when the menu changes mid-chat. The developer needs backup models that won't break any of this.

Server-side fallback (beta on the Claude API, header `server-side-fallback-2026-07-01`) retries safety-classifier refusals, and every model in a `fallbacks` list must handle the features that the request uses:

- **Forced tool use:** each listed model must accept it.
- **Async tools:** each listed model must support them. With `"default"` routing, models that don't are skipped.
- **Mid-conversation changes:** each listed model must support `system` messages, which rules out Claude Sonnet 5.

Per-message effort is also a `system` message, so the same rule covers it. Claude Opus 4.8 ignores per-message effort and returns no error.